**What downloads skills and decides where tools work?**

Downloading a session's skills, fixing the working directory and setting the path policy all belong to one object on a self-hosted Claude Managed Agents (beta) worker. Its path rules apply to the file tools, not to `bash`, and are not a sandbox. Python SDK users find the object in `anthropic.lib.tools.agent_toolset`, next to the toolset function `beta_agent_toolset_20260401`. It is the execution context for tool calls, named `AgentToolContext`:

```python
from anthropic.lib.tools.agent_toolset import AgentToolContext
```